**Q: I assumed turning on the advisor in `multiagent_20261001` was enough and Claude Managed Agents would choose a model for me. Is that wrong?**

It is: an enabled advisor needs its `model`. The `advisor` member of a `multiagent_20261001` configuration, sent in `multiagent` to the beta Create Agent endpoint (POST `/v1/agents` with `managed-agents-2026-04-01` in the `anthropic-beta` header), controls whether the session's primary thread can consult another model mid-turn. Name that model when you enable it:

```json
"multiagent": {
  "type": "multiagent_20261001",
  "advisor": {"type": "enabled", "model": "<model ID>"}
}
```

The alternative, `{"type": "disabled"}`, gives the agent no advisor. That is also the default, so a new agent created without `advisor` has none.